**One transfer, one ASM record**

Two records for one liquid handler transfer is an error in Allotrope Simple Model (ASM) output:

```json
[
  {"measurement identifier": "OP_001", "transfer type": "Aspirate", "volume": {"value": 26, "unit": "μL"}},
  {"measurement identifier": "OP_002", "transfer type": "Dispense", "volume": {"value": 26, "unit": "μL"}}
]
```

Aspirate and dispense belong in a single measurement. Its `sample document` records `source well location identifier`, `destination well location identifier`, `source well plate identifier` and `destination well plate identifier`. The rule is called transfer pairing in the field classification guide of the Bio-Research plugin's instrument-data-to-allotrope skill.